`view=full` tells the beta Managed Agents memory store API on Amazon Bedrock to include the `content` of each `memory` or `memory_version` in the response. On list operations this setting comes with a cap: each page holds at most 20 items. List operations use `view=basic` by default, so the cap described here matters when a caller sets the `view` query parameter to `full`.